**The Infor plugin for Claude: an overview**

The Infor plugin connects Claude to Infor CloudSuites, and it starts with Infor M3. It is listed on the Claude marketplace at claude.com/marketplace/plugins/infor, where the page carries an "Add to Claude" link.

*Scope.* The listing presents the plugin as unlocking Claude for Infor apps with Velocity Suite. It describes two kinds of use, getting live answers and taking action, and it names four areas where they apply: orders, inventory, production and finance.

*Permissions.* One condition covers both kinds of use. In the listing's words, the answers and actions take place "all within your own Infor permissions." The boundary is therefore the access that the person using the plugin holds in Infor.

*Tools.* The marketplace page lists the plugin's tools by name, and every name begins with the prefix `M3_`, which matches M3 as the starting point. Six of them are:

```
M3_APS370MI_LstRecByPO
M3_APS450MI_CheckLineTol
M3_ARS200MI_SearchInvoices
M3_CMS055MI_LstByCustomer
M3_CMS975MI_Search
M3_CPS100MI_SelTotalLoad
```

The wording on coverage deserves care. The listing says that the plugin connects Claude to Infor CloudSuites "Starting with M3," so M3 is the one system that it names, and it is the system named in the prefix of each listed tool.